Setting up storage on Claude Platform, an administrator creates an Amazon S3 bucket, an encryption key, and roles, and might wonder whether expired encrypted prompts, responses, and model reasoning also need a cleanup process. They don't, since Anthropic itself removes each object from the bucket once everything inside is past the retention period (up to 28 days after the request). Old versions, along with some objects, remain longer. This is how Sealed Safety Data is handled in the Enterprise Frontier Safeguards beta.